**Q: Finance asked me for the total cost of Claude Meetings. Can I just take the `claude_meetings` row from the cost report?**

That row can understate it. In Anthropic's beta Get Cost By Dimension endpoint (`GET /v1/organizations/analytics/cost`), the product value `claude_meetings` covers work that Claude Meetings runs for the organization rather than for a user account. Two kinds of Meetings cost appear elsewhere:

- Some of that organization-level work is reported under `claude_code`, including work from before your organization's reports began to show `claude_meetings`.
- Other Meetings usage, such as Claude using a member's connectors in a meeting, is reported as that member's own usage and not under `claude_meetings`.

Tell finance that the row shows only part of the Meetings spend.